Darnell, a contractor building an internal admin dashboard, fetches a trace export's configuration and finds no names of the teams it applies to. He suspects a bug in his parsing.

His code is fine. In the Claude API, a telemetry destination (an OpenTelemetry destination registered for an organization) can be of the `include` or `exclude` kind, and such a destination has a workspace list. That list isn't part of the destination object, so retrieving the destination doesn't return it. Reading it takes a separate request that lists the destination's workspaces:

```
GET /v1/organizations/telemetry_destinations/{destination_id}/workspaces
```

Darnell's dashboard therefore needs two calls: one to retrieve the destination for its configuration, state and most recent delivery results, and this one for the workspaces on its list.